# Running a Claude apps gateway and self-hosted runners after Claude Code 2.1.268

Claude Code 2.1.268, released on September 10, 2026, added four things for administrators who operate their own infrastructure. This how-to goes through them in the order an upgrade tends to raise them.

**1. Align cost figures.** The Claude apps gateway keeps a spend meter. From 2.1.268, setting `pricing:` in `gateway.yaml` caused signed-in Claude Code clients to receive those same rates through managed settings. As a result, what a developer saw in `/cost` and what telemetry reported agreed with the meter.

**2. Read the new network warnings.** The release added a startup warning that appeared when `access_control.allow_cidrs` was empty. A second warning fired once, the first time a request reached the gateway from a public address.

**3. Allow sign-in on your own public range.** If the gateway sits on a public IPv4 block that belongs to your organization, use the `gatewayInternalNetworks` managed setting. It was added so that administrators could permit `/login` to a gateway on that block.

**4. Decide whether runners keep session state.** The self-hosted runner gained a flag that deleted each session's per-session directories under `<base-dir>/_sessions/` when the session ended:

```bash
claude self-hosted-runner --remove-session-state
```

The flag was off by default, so this cleanup happened only when an operator passed it.

To confirm which version a client machine has installed, run `claude --version`.